Key References is the last heading in the summary format of the Claude Cookbook's "Session memory compaction" recipe, a Python example in which Claude condenses a long conversation. It holds the details needed to continue, in four groups: identifiers, values, context and citations. Credentials belong among the values only in redacted form. The prompt lists the groups as follows:

```text
- Identifiers: IDs, paths, URLs, names, keys
- Values: numbers, dates, configurations, credentials (redacted)
- Context: relevant background information, constraints, preferences
- Citations: sources referenced during the conversation
```